A research engineer has a long prompt typed into Claude Code when he decides another model would suit it better. He assumes he must erase the draft to change settings.

`Option+P` on macOS, or `Alt+P` on Windows and Linux, switches models and leaves the prompt intact. On macOS, this one needs Option configured as Meta in the terminal.

Related keys adjust other settings. `Option+O` (macOS) or `Alt+O` (Windows/Linux) turns fast mode on or off. `Option+T` or `Alt+T` toggles extended thinking, though thinking stays on for models such as Opus 5.5. To change the effort level for the current session, `Shift+Up` moves to the next higher level and `Shift+Down` to the next lower. The alternative is `Ctrl+X` followed by `=` or `-`.